**Q: I figured ToolUniverse was only a pile of lookup databases. I work on single-cell data and some protein sequence problems, so is there anything model-based in there for biology?**

There is. Alongside biological databases such as UniProt and Ensembl, the ToolUniverse integration for Claude includes biological foundation models. For your protein work, it offers ESM, which is a set of protein language models. For your single-cell work, it offers TranscriptFormer, which provides single-cell foundation models. Claude reaches both through the ToolUniverse desktop extension in the Claude Desktop App. ToolUniverse acts only as an integration platform for such third-party resources, and it isn't responsible for their accuracy, completeness, or continued availability.